Users of a language-learning app report that lessons load slowly and sometimes fail. The backend developer on the case wants to hunt for sluggish calls and recurring errors, then send a teammate a link to what she finds. The app's monitoring lives in Grafana Cloud.

Besides its incident, alerting, dashboard, and annotation tools, the Grafana Cloud plugin for Claude lists several others. Three have names that fit her task: `find_slow_requests` for the slow loading, `find_error_pattern_logs` for the failures, and `generate_deeplink` for the link.

The marketplace listing also names `ask_assistant`, `describe_infrastructure`, `describe_clickhouse_table`, `get_datasource`, and `get_assertions`. All of them come through the plugin's single hosted MCP endpoint, so she has nothing to self-host. She does need the Assistant Cloud MCP User role, and an administrator must accept the Grafana Assistant terms and conditions.